# Code review: a Python agent that reads GitHub issues over MCP

The submitted script used the Python Claude Agent SDK with GitHub's remote MCP (Model Context Protocol) server and printed only the final result. These comments explain what was kept and what was added.

**Server settings: approved.** `"type": "http"`, the URL `https://api.githubcopilot.com/mcp/` and an `Authorization: Bearer` header are correct. The header carries a GitHub personal access token read from `GITHUB_TOKEN` (set with `export GITHUB_TOKEN=YOUR_GITHUB_PAT`), and that token needs read access to every repository being queried.

**Permissions: approved.** With the server named `github`, listing issues calls for `mcp__github__list_issues` in `allowed_tools`.

**No status check: change requested.** When an MCP server is unavailable, the agent can fall back to built-in tools and still produce an answer. If the status is `failed` or `needs-auth`, look into the error before relying on the result. Print the status from the system init message.

**No record of tool calls: change requested.** Log each content block of an `AssistantMessage` whose name starts with `mcp__`.

The revised script:

```python
import asyncio
import os
from claude_agent_sdk import (
    query,
    ClaudeAgentOptions,
    ResultMessage,
    SystemMessage,
    AssistantMessage,
)


async def main():
    options = ClaudeAgentOptions(
        mcp_servers={
            "github": {
                "type": "http",
                "url": "https://api.githubcopilot.com/mcp/",
                "headers": {"Authorization": f"Bearer {os.environ['GITHUB_TOKEN']}"},
            }
        },
        allowed_tools=["mcp__github__list_issues"],
    )

    async for message in query(
        prompt="List the 3 most recent issues in anthropics/claude-code",
        options=options,
    ):
        if isinstance(message, SystemMessage) and message.subtype == "init":
            print("MCP servers:", message.data.get("mcp_servers"))

        if isinstance(message, AssistantMessage):
            for block in message.content:
                if hasattr(block, "name") and block.name.startswith("mcp__"):
                    print("MCP tool called:", block.name)

        if isinstance(message, ResultMessage) and message.subtype == "success":
            print(message.result)


asyncio.run(main())
```

In Python the server list comes from `message.data.get("mcp_servers")` on a `SystemMessage` whose `subtype` is `"init"`.